**Object form versus string form of the fallback credit token**

A retry can present its fallback credit token as a string or as an object, and the object form depends on a beta. The token comes from a refusal and keeps the retry on another model from paying again to cache the conversation. To use an object, include `fallback-credit-2026-07-01` in the `anthropic-beta` header. Otherwise, switch to the string form. An object sent with that beta missing draws a 400 `invalid_request_error` from the Claude API:

```text
fallback_credit_token: Input should be a valid string
```